**Is Claude Platform OAuth stable enough that I can build on it once and forget about it?**

Plan on revisiting your integration. Claude Platform OAuth is a Beta Service, which means prerelease software, and its endpoints, parameters and behavior can all change while the beta lasts. Anthropic also cautions that it might not be suitable for production use. The service is provided under your agreement with Anthropic, such as the Commercial Terms of Service, together with the Service Specific Terms. If you are deciding whether to put a customer-facing flow on it, treat the current URLs and request parameters as values that may need updating later.